**Q: Checking my reading before a review: if I never set `default_config` on the memory toolset of an `anthropic_beta_bedrock_agent`, the tools are on and use the always-allow policy?**

A: That is correct. In the Anthropic Terraform provider's resource for a Managed Agents agent on Amazon Bedrock, `tools.memory_toolset_20261030.default_config` is the default configuration applied to all tools in the memory toolset. Its defaults are `enabled` true and `permission_policy` `always_allow`.

One caveat applies if the block was set earlier and then deleted. Removing it from the configuration keeps the current value, but editing or moving the list entry can reset it. Written out explicitly, the defaults look like this:

```terraform
memory_toolset_20261030 = {
  default_config = {
    enabled           = true
    permission_policy = { always_allow = {} }
  }
}
```